Your MCP server is running and its route is declared, but its hostname resolves to an IP that lies in none of the RFC1918 private ranges. The proxy of a Claude Platform MCP tunnel (research preview) refuses to dial it under the default settings and records `IP validation failed: <ip> is not a private address`. If you trust that address, list its narrowest CIDR in `upstream.allowed_ips` along with the private ranges your other servers use, since the setting replaces the default. Avoid `0.0.0.0/0` outside local testing, because it disables SSRF protection entirely.